**"Application event level" and "Telemetry resource attributes" for Claude Desktop**

"Application event level (Claude Desktop)" and "Telemetry resource attributes (Claude Desktop)" are two settings that Claude for Government release 2026.08.24.1 added under Config > Compliance and telemetry. The first chooses how much of Claude Desktop's application event log goes to the customer's telemetry collector. The second adds the customer's own labels to every record.